**Q: I work in HR and can't code. Is it true that people like me built a lot of Jamf's HR tools with Claude? What did the team make?**

A: It's true: Anthropic's case study says non-technical employees created many of Jamf's HR use cases. It gives three examples of what the department implemented. Automated new hire data eliminated five years of manual copying and pasting from another software tool. A monthly policy review Skill, one of Jamf's reusable Claude Skills, flags compliance deadlines across regions before they are missed. The team also built an HR virtual agent that deflects Tier 0 inquiries before they reach the service desk.